A graduate student wants his research agent to remember notes between sessions on a lab machine. Each time work arrives, the launcher script quits at once. In the `docker-memory/` self-hosted sandbox demo from anthropics/claude-quickstarts, that script is `on-work.sh`, which starts one sandbox per claimed session. It logs `carried no per-session secret` and exits 1.

The cause is that his environment issued no per-session token. In `docker-memory/` the environment key never enters a container, so without the token the sandbox would have no credential. Memory needs that token. The `openshell/` demo fails with the same message for the same reason.

The runbook's fix is to use the `docker/` demo on that environment. That baseline has no memory store and passes the environment key into its containers. An agent can read its container's environment, so those containers protect the host, not sessions from each other.